**When analytics, spend limits and RBAC got GA methods in Java**

Analytics, spend limits and role-based access control (RBAC) received generally available methods in the Anthropic Java SDK on 2026-11-02. Sessions gained error types for reaching a tool use limit and a compaction limit, named `tool_use_limit_reached_error` and `compaction_limit_reached_error`, while `user_profile_id` appeared on both Workspaces and External Keys. All of these changes shipped in version 3.4.0.